**Architecture record: thinking in a long-lived trip-planning assistant on Claude Opus 4.8**

*Status:* accepted.

*Situation:* The assistant uses the Claude API with message threads (`thread`), the advisor tool, server tools and context management. Claude Opus 4.8 doesn't think unless the request sets `thinking`, so we had to choose.

*Decision:* Every thread starts with adaptive thinking.

```json
{"model": "claude-opus-4-8", "thinking": {"type": "adaptive"}}
```

*Reasons and consequences:*

1. **The choice can't be revisited mid-thread.** `thinking` is fixed for a message thread. The two exceptions are `display` and `block_binding`, and the latter needs the `thinking-binding-controls-2026-08-01` beta.
2. **Thinking block clearing requires it.** We configure clearing through `context_management`, and that returns a 400 error when thinking is off. A thread started without thinking couldn't use clearing.
3. **Compaction inherits it.** Whether we compact on demand with `compaction` or at a token threshold with a `compact_20260112` edit, the summary call runs under the request's `thinking` and stays within `max_tokens`. We size `max_tokens` with that call in mind.
4. **The advisor is outside its reach.** With the advisor tool in `tools`, our `thinking` value applies to the executor only.

*Monitoring change:* We removed an alert that fired whenever `usage.output_tokens` exceeded `max_tokens`. A request with server tools can call the model more than once, so its reported output can legitimately be higher than the limit.